Kwame has two sprints to improve a furniture store's shopping assistant and suspects it needs a dozen fixes. He needs to know what to tackle first.

Step 3 of `/review-commerce-agent`, a command in the commerce-builder plugin for Claude Code, produces a conversion table against the `anthropics/commerce-agents` reference. It has one line for each row of the agent map, and a row that already matches says so.

The order follows three reasons. The evals row comes first when it applies, since it measures the rest. The request row comes early, because it is config and assembly code and its effect shows in the next turn's usage. The loop row, which concerns who owns a conversation, is the largest and comes last.

After presenting the table, the command stops and asks which rows to convert, so Kwame chooses what fits his two sprints.